**Q: Moving Claude Haiku 4.5 calls from the Claude API to Bedrock InvokeModel. Same model string, `claude-haiku-4-5-20251001`, right?**

No, the string changes. `claude-haiku-4-5-20251001` identifies Claude Haiku 4.5 on the Claude API. InvokeModel belongs to Amazon Bedrock's `bedrock-runtime` endpoint, where the model goes by a Bedrock-style ID:

```
global.anthropic.claude-haiku-4-5-20251001-v1:0
```

Compared with the Claude API form, it adds `global.anthropic.` at the front and `-v1:0` at the end, while the `20251001` date in the middle is unchanged. Converse is served by `bedrock-runtime` too, so use this same ID if some of your calls go through that API. The short alias `claude-haiku-4-5`, which on the Claude API resolves to the pinned snapshot `claude-haiku-4-5-20251001`, is not the ID listed for `bedrock-runtime` either.